**Grouping by product works on every analytics endpoint, right?**

*I planned to reuse `group_by[]=product` for artifacts and for chat projects and expected the same five products back.*

Support varies across the Claude API's organization analytics endpoints. On `/artifacts`, only four products occur: `chat`, `claude_code`, `cowork` and `chat_cowork_unified` (Chat and Cowork unified, Cowork's features inside claude.ai chat). Those are the surfaces that create artifacts, so `office_agent` doesn't appear there.

`/apps/chat/projects` has no product dimension at all. Putting a `product` entry in either `group_by[]` or `filter[]` on that endpoint gets the request rejected, so remove it from those calls instead of reusing one set of parameters everywhere.